Tomás had an agent on Sonnet 4.5 that analyzed very long log archives. He split each archive into pieces and stitched the findings together, because he wanted more material in view than he could fit at once.

Version 0.1.58 of the Claude Agent SDK for TypeScript offered a direct route. It added the `betas` option, which enables beta features. At that version the supported value was `'context-1m-2025-08-07'`, which turned on a 1M token context window.

Tomás upgraded to 0.1.58 and passed `'context-1m-2025-08-07'` through `betas`. Two limits applied. The larger window was a beta feature, and the release listed it for Sonnet 4 and Sonnet 4.5, so his choice of Sonnet 4.5 qualified. Details on beta values are at https://platform.claude.com/docs/en/api/beta-headers.